# Decision Guide: Which Deal Desk File to Open

Deal Desk is the workshop app for the Claude Managed Agents API in Anthropic's anthropics/cwc-workshops repository. Its `solution/` app is the completed reference. Use the questions below to pick the right file in it.

**Are you listing sessions or starting a new one?** Open `app/api/sessions/route.ts`, with the plural `sessions`. It implements `sessions.list` and `sessions.create`, the latter taking an agent, environment, resources and vault.

**Are you acting on one existing session?** Open `app/api/session/[id]/route.ts`, with the singular `session`. It covers `sessions.retrieve` and `sessions.delete`.

**Are you building the row of tabs for sub-agent threads?** Deal Desk's coordinator delegates to sub-agents, and each has its own thread. The tab row is filled by `app/api/session/[id]/threads/route.ts`, which calls `threads.list`.

**Are you showing the events inside one thread?** Those `threads.events.*` reach the UI as server-sent events (SSE) through `app/api/stream/[id]/thread/[threadId]/route.ts`.

**Are you tracing how an event becomes a chat message?** Read `lib/chat.ts`, the reducer that converts Managed Agents events into chat messages.

**Are you looking for the API client or a provisioned ID?** The Anthropic client lives in `lib/anthropic.ts`, which also looks up IDs from `.env`.

The last two answers hold equally for `starter/`, because the `lib` code is identical in both apps. Only the route handlers under `app/api` differ between them.